**Do I need to change a retention setting before calling Claude Opus 5.6 or Claude Fable 5.2 on the Claude API?**

That depends on your organization's arrangement. Both are Covered Models, which require 30-day data retention unless your organization qualifies to use them with zero data retention. A Claude API organization with standard data retention already meets that requirement, so no retention change is needed. An organization with a legacy zero data retention (Legacy ZDR) arrangement can meet it by enabling 30-day retention for a workspace in the Claude Console and sending those requests from that workspace. The organization's other workspaces keep Legacy ZDR.